Lena, a recruiter at a game studio, has two signed offers on her desk, a current illustrator whose terms are changing, and a new hire asking when the money arrives. She wants to know whether she can handle the paperwork side from Claude.

The Deel plugin for Claude, which connects Claude to a user's Deel account, includes contract tools that line up with her list:

```
create_a_new_contract
create_contract_for_eor
amend_contract
get_contract_payment_dates
```

Two of them create contracts, with `create_contract_for_eor` named for EOR (employer of record) arrangements. `amend_contract` concerns changes to an existing contract, and `get_contract_payment_dates` concerns a contract's payment dates. Deel's listing in the Claude marketplace says that users manage contracts in natural language, so Lena adds the plugin with "Add to Claude" and describes what she needs in plain sentences.